"It worked for sessions, so I copied the headers over," explains a developer whose hotel housekeeping scheduler now gets a 400 each time it tries to set up long-lived notes for its agent.

Those notes live in a Claude Managed Agents memory store, a workspace-scoped set of small text documents that persists across sessions. Memory stores are in public beta and have their own beta header, `agent-memory-2026-07-22`. The developer's copied settings added `managed-agents-2026-04-01` as well, and a memory store request that carries both headers is rejected with a 400.

Removing `managed-agents-2026-04-01` from these calls fixes it. Nothing needs to be added in its place, because the SDK sends `agent-memory-2026-07-22` automatically on every `client.beta.memory_stores.*` call in Python. One exception is worth remembering: attaching a store to a session counts as a session call, and that call still uses `managed-agents-2026-04-01`.